**When no desktop extensions arrive in Claude Enterprise**

If every desktop extension is missing after Claude Desktop migrates from a cloud provider to Claude Enterprise, the administrator has four conditions to check, since each one alone excludes all extensions from the migration. Desktop extensions may be turned off for the whole organization. Otherwise the Claude Enterprise configuration may hold a blocking value: `true` for `isDesktopExtensionSignatureRequired`, `false` for `developerModeEnabled`, or `false` for `isDesktopExtensionEnabled`.